**Choosing an urgent-mail listener: fixed rule or score**

The email-agent demo (anthropics/claude-agent-sdk-demos) includes two TypeScript listeners for spotting urgent messages. A listener is a script with a `config` and a `handler`, and both of these set `event: "email_received"`. Neither config describes which mail matters, because the demo's examples filter inside the handler and return early when a message does not qualify.

**Start from `boss-urgent-watcher.ts` when one sender matters.** This listener, with id `boss_urgent_watcher`, opens with a guard:

```typescript
if (!email.from.includes("boss@company.com")) return;
```

It then lowercases the subject and continues only if it contains "urgent", "asap", "important" or "critical". The outcome is all or nothing. A match produces a `priority: "high"` notification and a star, and anything else is ignored.

**Start from `smart-urgent-detector.ts` when urgency can come from anyone.** This listener, with id `smart_urgent_detector`, adds up evidence in a helper named `calculateUrgency(email)`:

- Subject: critical +4, urgent +3, asap +3, important +2, deadline +2.
- Body: immediately +2, by end of day +2, urgent +1, deadline +1.
- Sender: `ceo@` +3, `boss@` +2.
- Timing: +1 if sent less than an hour ago.

The total is capped at 10 with `Math.min(score, 10)`, and the response is graded. Below 6 the handler exits silently, at 6 or 7 it notifies with `priority: "normal"`, and from 8 up it notifies with `priority: "high"` and stars the message.

The two can disagree. A day-old message from boss@company.com with the subject "Important" and a plain body triggers the fixed rule, yet it scores only 4 in the detector, which stays silent.